# Decision guide: which evaluation output answers your question?

The Level 3 evaluation (summary indexing plus Claude re-ranking) in the Claude Cookbook's Python guide "Retrieval augmented generation" (July 2024) reports results in three places.

**To compare Level 3 with other configurations, open the JSON.** The file `evaluation/json_results/evaluation_results_level_three.json` labels the run "Summary Indexing + Re-Ranking" and stores `average_precision`, `average_recall`, `average_f1`, `average_mrr` (mean reciprocal rank) and `end_to_end_accuracy`.

**To find the questions that failed, open the CSV.** A pandas DataFrame is saved to `evaluation/csvs/evaluation_results_detailed_level_three.csv` with the columns `question`, `retrieval_precision`, `retrieval_recall`, `retrieval_mrr` and `e2e_correct`. Retrieval scores and answer correctness share a row, so you can look for questions where good retrieval still led to a wrong answer.

**To check that a run is progressing, watch the console.** Running averages are partial and should not be reported as the result. In the recorded run, made with Claude 3 Haiku generating and Claude 3.5 Sonnet judging, the first 10 questions gave precision 0.50, recall 0.80 and MRR 1.00. By question 50 those values had dropped to 0.44, 0.70 and 0.88.

**Before reading retrieval and end-to-end numbers side by side, check the database argument.** The published code hands a different database object to each test:

```python
evaluate_retrieval(retrieve_advanced, eval_data, level_three_db)
evaluate_end_to_end(answer_query_advanced, level_two_db, eval_data)
```

As a result, the retrieval columns and averages come from `level_three_db`, while `e2e_correct` and `end_to_end_accuracy` come from answers generated against the Level 2 object, `level_two_db`.